The Admin API offers Claude Platform organizations an additional way to handle customer-managed encryption keys (CMEK). A CMEK key is one that the customer creates in AWS KMS, Google Cloud KMS, or Azure Key Vault so that Anthropic can encrypt certain data at rest with it. Through the Admin API, that encryption key can be added and attached. Attaching is permanent, since an attached key can't be removed or replaced.